The Domino's India plugin for Claude, an ordering integration for India only, provides 15 tools. Its Claude marketplace listing gives them in alphabetical order:

- `browse-menu`
- `get-applicable-promos`
- `get-loyalty-menu`
- `get-product-recommendations`
- `get-recent-orders-for-reorder`
- `get-saved-addresses`
- `get-wallet-balance`
- `initialize-shopping-cart`
- `manage-auth-otp`
- `manage-loyalty-enrollment`
- `order-status`
- `place-order`
- `refresh-auth-token`
- `resolve-delivery-store`
- `track-live-order`

Tools that are transactional or handle personal data require a session authenticated with a one-time password (OTP).